**The GitHub event option in the Edit scheduled task dialog**

**GitHub event** is the menu option that adds a GitHub trigger to a Claude Code cloud scheduled task (research preview) on the web. To use it:

1. At claude.ai/code/routines, click the task, open the menu next to its name, and select **Edit**.
2. In the **Edit scheduled task** dialog, click **+** in the **Trigger** row and select **GitHub event**.
3. Change the repository if needed, choose an event, and optionally add filters.
4. Click **Save changes** to apply the trigger.

The Claude GitHub App must be installed on the repository.